**`client.beta.organization.federation.rules.create()`**

`federation.rules.create()` defines a workload identity federation (WIF) rule in the Claude Admin API. The rule names an issuer, the conditions a token must `match`, a `target` service account, a workspace, an OAuth scope and a token lifetime. Below, `issuer` is a registered GitHub Actions issuer and `sa` a service account. The Python SDK call (releases from August 26, 2026 on) needs an `org:admin` OAuth token.

```python
client.beta.organization.federation.rules.create(
    name="gha-deploy",
    issuer_id=issuer.id,
    match={"audience": "https://api.anthropic.com",
           "claims": {"repository_id": "<repo-id>", "repository_owner_id": "<owner-id>",
                      "ref": "refs/heads/main", "event_name": "push"}},
    target={"type": "service_account", "service_account_id": sa.id},
    workspace_id="wrkspc_...",
    oauth_scope="workspace:developer",
    token_lifetime_seconds=600,
)
```